**`stop_reason: "tool_use"` in the Claude Messages API**

`stop_reason: "tool_use"` marks a Messages API response in which Claude has determined that a tool call is needed and is waiting for its result. The content array of that response holds a `tool_use` block with three pieces of data: the tool's `name`, a unique `id`, and the structured `input`. With `response` returned by `client.messages.create` in the Anthropic Python SDK:

```python
print(f"stop_reason: {response.stop_reason}")
# stop_reason: tool_use
```